For "overlap," an interview-practice coach repeats the final two summarized messages after the summary. It also corrects the candidate's typos in recent turns and drops a stray "ok." The app runs on `claude-sonnet-5-6` and passes thinking blocks back.

Each habit is a problem under compaction on the Claude API (beta, `compact-2026-09-04`). `claude-sonnet-5-6` has preserved thinking, so it checks earlier thinking against the conversation that produced it. For kept turns, the ones after the compaction block, this means:

- Summarized messages aren't sent again.
- Every kept message goes out exactly as it stands in the history.
- Nothing is skipped or added between the last summarized message and the first kept one.

If the coach breaks one of these, the block is still accepted. The failure shows up in the kept thinking, on the first later request that sends it.